Priya leads a small engineering team and tracks who has joined or left her team's Claude Platform workspace in a spreadsheet that keeps going stale. Anthropic's Compliance API already logs these changes, and `GET /v1/compliance/activities` returns them when she names the membership types in the `activity_types[]` filter. A member joining a workspace is `platform_workspace_member_added`, a departure is `platform_workspace_member_removed`, and a change to an existing member is `platform_workspace_member_updated`.

```
GET /v1/compliance/activities?activity_types[]=platform_workspace_member_added&activity_types[]=platform_workspace_member_removed&activity_types[]=platform_workspace_member_updated
```

Reads are logged as well. Looking at one member produces `platform_workspace_member_viewed`, and pulling the list of members produces `platform_workspace_members_listed`. Priya leaves those two out of her filter because she wants only changes. A page can hold fewer than `limit` activities while `has_more` is `true`, so her script keeps paging until `has_more` is `false`.